A research lab's LLM gateway enforces a budget for Claude Desktop use. Last term, two postdocs consumed most of it, and Professor Okafor asks the lab's administrator for a ceiling on each person, with a heads-up before anyone reaches it.

Claude Desktop can do this itself. Through its token limit keys, which are configuration settings, it can limit each user's tokens and warn users before they reach that limit. The token limit is separate from the gateway's budget, so the lab's existing budget stays as it is. The administrator sets it up with those keys and checks where the limit applies before relying on it.

In Claude Desktop 20.24353.0 or later, setting `usageLimitRequestUrl` adds a **Request more** button that opens the lab's own page when a user reaches the token limit and can't ask for more in the app. Devices need updating first.